**Stored versus applied settings of a Claude Tag Slack channel**

There are two views of a Slack channel's Claude Tag settings. One shows the channel's own stored values, where null marks a setting that the channel leaves unset and inherits; this view is the default. The other shows the values in effect after the settings levels above the channel are applied, and it is requested with `include_inherited=true`. Both arrive in the `settings` field of the same endpoint in Anthropic's beta Organization API, Get Slack Channel:

```
GET /v1/organizations/claude_tag/slack_channels/{id}
```